For Claude to use resources such as repositories and connectors inside a Slack channel or across a Slack workspace, that access can be grouped into a set with a name. Such a set is called a Claude Tag Bundle. The product it belongs to, in which Claude acts as a teammate in Slack, is called Claude Tag.